**On-call card: project tag report alerts**

Use this card when the scheduled Usage and Cost Analytics API job for project tags pages you. Reports by project and project tag are a beta feature, enabled with the header `analytics-usage-cost-2026-08-24`.

**First action.** If the job calls the API through an SDK or the `ant` CLI, confirm that it runs the latest version.

**The job failed with `400`.** Read the error and work through these questions:

1. *Does the organization have access to project tags?* Without access, the request returns `400`. The support article "Track spend by cost code with project tags" explains who has access.
2. *Did someone edit the grouping key?* Grouping by a tag key that the organization never created is rejected. Open https://claude.ai/admin-settings/tags and compare the key with the tag's name.
3. *Does the message name a limit?* A request that breaks a limit on grouping by project or project tag fails with a message that states the limit. Change the request to fit.
4. *Did the filter list grow?* Count all tag values in the request. Twenty is the maximum in total, so a twenty-first value causes the error. Spread the values over several requests.

**The job succeeded, but a team disputes its tag value.** Ask when the project tag was last changed. After a recent change, the report can still show the previous value or no value, so check the report again later.

**Someone asks which spend is untagged.** Filter for usage with no value. That lists only the rows that lack a tag value, and such rows are expected in these reports.